A 400 error on a `multiagent` configuration in the Claude Managed Agents beta can come from one particular combination: an empty `predefined_agents` list with inline agents switched off. The object below triggers it.

```json
{
  "type": "multiagent_20261001",
  "workflows": {
    "type": "enabled",
    "predefined_agents": [],
    "inline_agents": { "type": "disabled" }
  }
}
```

Adding an agent to the list avoids that error, as does keeping the default of `{type: "enabled"}`. The setting involved is `inline_agents`, which enabled `workflows` and enabled `subagents` both accept.